The first request after every deploy of a museum audio-guide backend never shows up in its timing records, although later requests do. The service is written in TypeScript, and it sends a warm-up question to Claude at startup, a few lines before its monitoring code runs.

The Anthropic TypeScript SDK (`@anthropic-ai/sdk`) can emit OpenTelemetry spans, which are timed records of individual operations. Getting those spans requires a registered tracer provider, the object that creates spans and hands them to processors. The registration has to happen before the first call that should be traced, so the warm-up question came too early.

The fix is to move registration to the top of startup:

```typescript
import Anthropic from "@anthropic-ai/sdk";
import { trace } from "@opentelemetry/api";

trace.setGlobalTracerProvider(provider); // provider: your tracer provider

const client = new Anthropic();
await client.messages.create({
  model: "claude-opus-5-6",
  max_tokens: 1024,
  messages: [{ role: "user", content: "Hello, Claude" }],
});
```